`[verify-pinpoint]` is the tag that Anthropic's aia-generation skill (ai-governance-legal plugin, claude-for-legal repository) gives to pinpoint citations drawn from model knowledge. A pinpoint citation points to an exact spot in a legal text: a specific EU AI Act article number, an annex reference, a Colorado AI Act subsection, an NYC LL 144 rule section or a sub-paragraph letter. The skill says these carry the highest fabrication risk and should always be verified against a primary source.